Browser use is the closer fit, compared with computer use, for a Claude Platform task that happens entirely inside webpages. Filling forms, reading page content and working across tabs are typical of such tasks. The tool is declared as a toolset in the Claude API:

```json
{
  "tools": [{ "type": "browser_toolset_20260801" }]
}
```

As with the computer use toolset, the entry has no `name`. Its individual member tools, the separate tools inside the toolset, are turned off through the `configs` field.